Nobody at a flooring company can remember how a pallet of adhesive was shared among last month's installs. The invoice lines name no jobs, and the owner has no allocation to give. For a case where the split is genuinely unknown, the ap-processor skill in Anthropic's small-business plugin gives Claude three steps: code the whole bill to the most likely job, flag it as unsplit, and say so. The skill's coding rules explain the choice by comparing two errors. A flagged single-job coding is fixable, while an invented three-way split looks correct and never gets revisited. The flooring bill therefore sits on one job with a visible flag, and the owner is told that it has not been divided.